**Will rollback cover the team's network share?**

Hannah administers systems for an architecture office. She wants a Python agent, built on the Claude Agent SDK, to update configuration files, some in a project folder on her laptop and others on the office's network share. She'd like one rollback that covers both places.

File checkpointing handles only the first half. Turned on with `enable_file_checkpointing=True`, it backs up files before the Write, Edit, or NotebookEdit tools change them, and `rewind_files()` (`rewindFiles()` in TypeScript) later returns them to an earlier state. It tracks local files only. Remote or network files are not tracked, so a rewind won't restore edits the agent makes on the share.

Hannah enables checkpointing for the laptop folder and doesn't count on it for anything stored on the network.